**Troubleshooting: unexpected output from the `ant` CLI**

**An interactive view opened when I ran a list command.** That is the explorer, which list commands launch by default when run in a terminal. Pass `--format auto` to override it.

**The command failed, but my output file is empty.** API errors are sent entirely to stderr, so redirecting stdout captures none of the report. The report starts with the method, URL, and response status, continues with the response body, and the process ends with exit code 1.

**The error body is longer than I need.** Use `--transform-error`, which behaves like `--transform` but operates on error responses. `--format-error` relates to `--format` in the same way. This request for a Claude Managed Agents agent that doesn't exist keeps only `error.message`:

```bash
ant beta:agents retrieve --agent-id agent_011CZZVDfwpymJkThABEftc3 \
  --transform-error error.message --raw-output
```

```text
GET "https://api.anthropic.com/v1/agents/agent_011CZZVDfwpymJkThABEftc3": 404 Not Found
Agent not found.
```

`--raw-output` is the reason that `Agent not found.` has no quotes.

**I filtered the error, yet a status line remains.** This is expected. The transform narrows the body, while the line with `GET`, the URL, and `404 Not Found` still precedes it.

**I set `--transform-error` and got the entire body.** The path you gave matched nothing in the response, and in that case the CLI falls back to the full body. Compare your path with the fields shown, then correct it.